**Catching up on missed session events**

Events that occurred before a connection opened aren't replayed on a Claude Managed Agents stream, so a Python client with async tools, where calls run alongside the agent's work, fetches them separately. The live connection comes first, through `client.beta.sessions.events.stream(session.id)`. Next, `client.beta.sessions.events.list(session.id)` supplies the past, filtered to entries that have `processed_at`. One pass over that list records which calls already have results. The handler then walks old and new events as one sequence, passing over any event ID handled before, and that sequence is `itertools.chain(history, stream)`.